**Removing ANSI styling from MCP Inspector output**

Two places in the MCP Inspector package can have their ANSI styling removed through the environment: the sign-in prompt that the CLI client sends to stderr, and everything that the experimental `mcpdo` connection client prints under `--format text`. For the latter, the result matches passing `--plain`. The variable that does this is `NO_COLOR`, and its content does not matter as long as it is not empty. The CLI and `mcpdo` are the programs that read it.